**Q: Got a 400 trying to attach a Claude Tag Bundle to a Slack group DM. Bug?**

Not a bug. In the beta Claude Tag API, a Slack group direct message takes no Bundle, and the Attach Bundle endpoint (`POST /v1/organizations/claude_tag/bundles/{bundle_id}/targets`) returns HTTP 400 when you try. The endpoint attaches a Bundle to a Slack channel (`type: "slack_channel"`), where it can be used in that channel only, or to a Slack workspace (`type: "slack_workspace"`), where it can be used in the workspace and every channel in it. Either target must already be set up. If your code loops over Slack conversations, skip the group direct messages.